**Q: HTTP MCP server, state keyed on `Mcp-Session-Id`. Migration steps?**

SEP-2567 (created 2026-03-11) says such servers must migrate to explicit handles, meaning server-minted IDs that the model threads through later tool calls. The work is mechanical and takes three steps:

1. Replace the session-scoped state map with a map keyed by handle.
2. Add a `create_*` tool that returns a new handle.
3. Add the handle as a parameter to every stateful tool.

For a shopping cart that was scoped to the session, the tools end up shaped like this:

```
create_basket()            -> returns basket_id
add_item(basket_id, ...)
```

Handles have no schema or wire format in the Model Context Protocol. On the wire, `basket_id` is an ordinary string, and the pattern lives entirely in your tool design.